**Which transport to choose for a remote MCP server in Claude Code**

Cloud-based services support one Model Context Protocol (MCP) transport more widely than any other, and it is also the one recommended for connecting Claude Code to remote servers: HTTP. Notion illustrates the setup, with `notion` as the server name and its endpoint as the URL:

```bash
claude mcp add --transport http notion https://mcp.notion.com/mcp
```

Other services follow the general form `claude mcp add --transport http <name> <url>`.